**Timeline: from a Zendesk signal to a tested AI coach at Wondr Health**

Anthropic's case study traces how Wondr Health, a digital health company with a weight management program, arrived at Wonda, its Claude-powered AI coach.

**Before the build.** Wondr's existing Zendesk bot surfaced something unexpected. Under anonymity, participants were raising questions they wouldn't ask a human, which pointed to an opportunity for an AI coach.

**Choosing a partner.** Wondr brought in Blank Metal, an AI-native engineering firm that helps enterprises move AI from pilot to production and uses Claude for its own operations before deploying anything for a client. Chief Revenue Officer Elli Rader described Wondr's goal as testing how AI could help its programs reach more people without compromising coaching quality.

**Building.** From day one, the architecture was designed for production and not as a prototype. The team established Wonda's behavior on synthetic data outside Wondr's systems. Real participant health information stayed out of the build, and the work surfaced the modernization that Wondr's environment would need for production.

**Testing.** Wondr's clinical and coaching teams got direct access to Wonda's responses through a Next.js testing console on Vercel, with no need for engineering support. The console covered six user personas, each built with realistic simulated metadata. Wondr's team put 700+ questions through Wonda before any real participant met it.

**Status at publication.** The engagement ran across three sprints. Its first phase, which reshapes the onboarding experience, had been built and tested and was heading into a beta rollout.